**Upgrading the model while leaving the API version alone**

A 400 error can appear even when an application has never adopted Claude API version `2026-10-21`. Suppose the application keeps its earlier API version, switches to Claude Mythos Preview or to a Claude 4.7 or later model, and begins to fail. A likely cause is a request parameter that these models refuse at non-default values on earlier API versions. The parameters to look for are `temperature`, `top_p` and `top_k`; a non-default value for any of them produces the 400.